A new hire in a museum's education department asks why colleagues have a certain company add-on and he does not. The administrator handling his ticket needs to see who that add-on is meant for.

In the beta organization Plugins API on the Claude platform, that information lives in installation settings. They apply to organization-owned Plugins and say which members a Plugin is for. List Plugin Installation Settings returns them:

```
GET /v1/organizations/plugins/{plugin_id}/installation_settings
```

The response puts the most recently created settings first. Each setting targets either the whole organization or one RBAC Group, so the administrator can read the list to see which targets the Plugin has settings for. For a member-owned Plugin, the related listing is a different one, its shares, at `GET /v1/organizations/plugins/{plugin_id}/shares`.